The tool runner in the Anthropic SDK handles tool execution automatically, and it accepts Model Context Protocol (MCP) tools that the client-side MCP helpers have converted to Claude API tools. It sits in the SDK's beta namespace under these names:

- Python: `client.beta.messages.tool_runner()`
- TypeScript: `client.beta.messages.toolRunner()`
- Java: `client.beta().messages().toolRunner()`
- PHP: `$client->beta->messages->toolRunner()`
- C#: `client.Beta.Messages.ToolRunner()`
- Go: `client.Beta.Messages.NewToolRunner()`